**Q: We're splitting customer traffic for ZDR on Claude. Where do our own team's requests go? We might adopt Enterprise Frontier Safeguards later.**

They go in neither customer group. A platform offering zero data retention (ZDR) separates eligible end customers from ineligible ones, and its own usage lives in a third place: another workspace, account, project, or subscription, depending on the platform.

Planning to adopt Enterprise Frontier Safeguards changes the recommendation. In that case, put your own usage in a separate organization, which means you move that traffic only once.

Talk to your Anthropic account team before creating the organization and plan its setup together. A new organization might not have Legacy ZDR when it starts.